Every overridable field of `agent_with_overrides`, the object that adjusts an agent for one Claude Managed Agents session, is tri-state, meaning it can be sent in three ways:

| Sent as | Result for the session |
|---|---|
| Omitted | Inherits from the referenced agent version |
| `null`, or `[]` for list fields | Cleared |
| A value | Replaces the agent's value in full |

Clearing works without restriction for `system` and `skills`. The fields `model`, `tools` and `mcp_servers` each have an exception in which clearing returns a 400 error.